**Outlasting the cache: a timing problem and its fix**

If a slow async tool keeps a Claude Messages API conversation paused for longer than the prompt cache lives, the cached content is gone by the time the result is ready. The application can prevent this by acting ahead of expiry. It takes the request to which Claude replied with the wait call and submits it once more, this time with `max_tokens: 0`. Certain requests aren't eligible for that value, so confirm that the request in hand is allowed to use it.